**Q: Claude Code made me a dashboard page on claude.ai this morning. If I ask for changes, will I end up with a new link to send around?**

No. That page is an artifact, a live web page that Claude Code publishes from your session, and when you ask Claude to revise it, Claude publishes again to the same URL. A plain request is enough:

```text
Add a per-region breakdown below the summary chart and republish.
```

You don't have to request every update yourself, either. A long-running task can republish the artifact as it makes progress, and those publishes go to the same address too. Artifacts are available on Pro, Max, Ultra, Team, and Enterprise plans.